Claude Code, an agentic terminal tool for software development, can assist when an API moves from one version to another. Anthropic's guide "How to integrate APIs seamlessly" (October 27, 2025) says it can analyze the schema differences between API versions, meaning the changes in data structure, and generate migration code. That code maintains backward compatibility during transition periods.